**Q: I'm new to Claude Code marketplaces. My plugin lives in a subfolder, so I wrote `"source": "plugins/my-plugin"` in `marketplace.json`, and validation says `Invalid string: must start with "./"`. What should I write?**

Add the leading `./`:

```json
"source": "./plugins/my-plugin"
```

A relative-path plugin `source` must begin with `./`, or `claude plugin validate` reports that error. There are two exceptions: the value `"."`, and a bare name under `metadata.pluginRoot`.

Write the path from the marketplace root, which is the directory that contains `.claude-plugin/`, and not from `.claude-plugin/` itself. Versions of Claude Code before v2.1.285 reported the missing prefix as `Invalid input` instead.